Maintenance data marked export-sourced in a freshness banner means that `breakdown-to-next-report`, `morning-plant-pulse`, `data-consolidate` or `root-cause-capa` read it from an export file. In the same situation, `daily-production-report` builds its "maintenance work orders in progress" line from the maintenance export if there is one, or drops the line and says so, while `breakdown-diagnosis` works from exported history without live asset records, open tickets or the current PM plan. All of this is what the Claude for Manufacturing plugin specifies when no custom CMMS (maintenance system) connector is live.